**Briefing: Photo Album Builder, a MegaScenes plugin**

Photo Album Builder is a plugin made by MegaScenes. It is listed in the Claude plugin marketplace at claude.com/marketplace/plugins/photo-album-builder, where it carries the label "Anthropic verified." The two company names play different roles in the listing: MegaScenes is the maker of the plugin, and Anthropic's name appears in the verification label.

**What goes in.** According to its marketplace listing, Photo Album Builder works from the user's photo library. It helps the user pick a set of photos from that library, with a minimum of 2 and a maximum of 14.

**What comes out.** The chosen photos are exported together as one finished album sheet, meaning a single sheet that holds the whole selection. The listing names two layouts for that sheet, grid and strip.

**Where it is kept.** The exported album sheet is saved in the user's MegaScenes account, an account with the same company that makes the plugin.

The listing puts the whole job in one sentence: Photo Album Builder "helps you pick 2 to 14 photos from your library and exports them as one finished album sheet — grid or strip — saved in your MegaScenes account."